**The three-session effort comparison in Claude Code**

The three-session effort comparison is a hands-on test of Claude Code's effort level, the setting that tells the model how many resources to spend on a task. You give one prompt to three separate, freshly launched sessions: the first at low, the second at the model's default, and the third at max. Each session starts in its own empty folder, outside any repo. You assemble the comparison yourself, because the `/usage` command reports only the session you are in.